An embedded engineer has been asked to produce a list of which files depend on which in a C codebase, ahead of a port to a new language. She opens an empty editor and wonders whether she has to write the parser herself.

She doesn't need to begin from nothing. The Claude Code Migration Kit ships three starter scripts for building a dependency map, the file that orders all the migration work:

```
scripts/depmap_python.py
scripts/depmap_ts.mjs
scripts/depmap_c.py
```

These scripts implement the contract laid out in the kit's prompt `prompts/01-dependency-map.md`, which asks for a deterministic script that emits one edge per line, counts in-repo files only, and computes the migration order and cycles. The kit's advice is to adapt one of them instead of writing from scratch, so `scripts/depmap_c.py` is her natural starting point.